Eddie AI, a plugin in the Claude marketplace that builds cuts from interview footage, lists a group of tools named for edits, sequences and segments, plus two named for export. The first group includes:

```
create_edit_result
create_video_sequence
append_to_edit
analyze_edit
delete_edit
crop_segments
animate_segments
```

The two export tools in the plugin's listing are `export_edit` and `export_selects`.